Nadia graduated in the spring and is now studying for the bar. During law school she analyzed her professors' old finals to decide where to spend review time, and she would like to do the same for the licensing exam with the same tool.

That tool, the exam-forecast skill of the law-student plugin in Anthropic's claude-for-legal repository, is the wrong fit. It is meant for class-specific finals. It works by finding patterns in a professor's past exams and combining them with the current class syllabus. The skill describes itself as irrelevant for bar prep and notes that bar prep, handled by the bar-prep-questions skill, has its own forecast model.

Nadia should turn to bar-prep-questions for her bar study. A friend still preparing for a particular professor's final would keep using exam-forecast.